About four weeks after onboarding, a QA engineer named Yuki opens her terminal and Claude Code tells her that her organization sign-in has ended. She starts writing a ticket, thinking her access was revoked.

A Claude Code sign-in to an organization managed from the Enterprise Admin Console lasts up to about a month. When Claude Code says that it has ended, the developer signs in again:

```text
claude auth login
```

Some organizations have a second sign-in, for a gateway or Amazon Bedrock proxy with its own sign-in, or for in-app Google, Workforce Identity, or Entra ID sign-in. In that case Yuki repeats it as well by running `/login` in Claude Code. If that sign-in goes through the identity provider, Google, or Microsoft Entra ID and she uses VS Code, she runs `claude auth login --organization-gateway` in a terminal instead.